**Reference: tools in the Caffeine connector for Claude**

Caffeine is an AI app builder that builds, deploys and hosts web apps from plain-language descriptions. Its connector in the Claude marketplace gives Claude a set of tools, all named with the prefix `caffeine_`. By name, they fall into three groups.

**Projects and workspaces.** Seven tools belong here:

```
caffeine_create_project
caffeine_delete_project
caffeine_list_projects
caffeine_list_workspaces
caffeine_show_project
caffeine_show_project_preview
caffeine_go_live
```

**Chat and sessions.** This is the largest group, and every name in it starts with `caffeine_chat_`. Among them are:

```
caffeine_chat_start_session
caffeine_chat_resume_session
caffeine_chat_detach_session
caffeine_chat_watch_session
caffeine_chat_send
caffeine_chat_reply
caffeine_chat_submit_form
caffeine_chat_session_status
caffeine_chat_session_transcript
caffeine_chat_tail
```

**Everything else.** Three tools sit outside both groups:

```
caffeine_auth_status
caffeine_credit_usage
caffeine_local_setup
```

**Conditions of use.** The connector needs a caffeine.ai account. Actions are treated differently depending on their effect. Those that are read-only run seamlessly, while anything that creates a project, changes one or deletes one always asks first.

**Telling the groups apart.** The part of the name after `caffeine_` is the quickest guide. When `chat_` follows, the tool is one of the chat and session tools. Names containing `project`, `projects` or `workspaces` belong to the project group, and `caffeine_go_live` is the one member of that group whose name contains none of those words. The remaining three names mention authentication status, credit usage and local setup.